On the train home, a restaurant manager opens Claude on her iPhone and hunts through the menus for a way to download her chat history. She finds nothing, borrows her partner's Android phone, and has no more luck there.

Nothing is wrong with either phone. A Claude data export can't be run from Claude for iOS or Claude for Android. Individual users on Free, Pro, Max, and Ultra plans start it from the Claude web app or from Claude Desktop. In either one, she does this:

1. Open Settings > Privacy.
2. Click "Export data".

The export covers her user information and chat history. After it has been processed, Claude emails a download link to the address associated with her account.